**Capping metered spend through the Claude API**

An organization that wants a ceiling on metered spend for a particular scope over a particular period creates a spend limit. Each limit covers exactly one scope and period pair, for example one Claude Enterprise member per month. The Claude API endpoint for this is a POST request to `/v1/organizations/spend_limits`, a beta organization method named Set Spend Limit.

```
POST https://api.anthropic.com/v1/organizations/spend_limits
```